To extend an equity-research report beyond its 25 required charts, an analyst can add views of customer acquisition trends (chart_19), unit economics evolution (chart_20), sales and marketing efficiency (chart_24) and R&D investment trends (chart_23). A product roadmap timeline (chart_21) and a geographic expansion map (chart_22) are also available, as are working capital trends (chart_25), a debt maturity schedule (chart_26), ownership structure (chart_27) and the distribution of analyst price targets (chart_35). Together these are the 10 optional charts that Task 4 of the initiating-coverage skill lists in `anthropics/financial-services`.